# Schedules and status on a Claude Managed Agents deployment

In Claude Managed Agents (beta), `POST /v1/deployments` returns a deployment object: an agent bound to an environment, initial events and, optionally, a recurring schedule. Two of its fields, `schedule` and `status`, describe when and whether the deployment runs.

## The schedule

A deployment whose `schedule` is null is manual-only. When the field is present, scheduled execution is enabled. The object carries `type: "cron"`, the cron `expression` and an IANA `timezone` such as "America/Los_Angeles" or "UTC", together with computed timestamps:

```json
"schedule": {
  "expression": "0 9 * * 1-5",
  "timezone": "America/Los_Angeles",
  "type": "cron",
  "last_run_at": "2026-03-16T16:00:09Z",
  "upcoming_runs_at": [
    "2026-03-17T16:00:00Z",
    "2026-03-18T16:00:00Z"
  ]
}
```

Looking backward, `last_run_at` records when the most recent scheduled run actually started. It stays null until a scheduled run completes, manual runs leave it unchanged, and the value survives archiving.

Looking forward, `upcoming_runs_at` holds at most 5 cron occurrences. These are nominal times, because every fire is offset by a small per-schedule jitter, and a run begins at its listed time or shortly afterward. The array has entries for both active and paused deployments. On a paused one it shows what the schedule would do if unpaused. Archiving empties it.

## The status

The computed `status` field has two possible values: `"active"`, meaning that the deployment can run sessions, and `"paused"`. Archiving has no status value of its own. An archived deployment reports `"active"` and is recognizable by a non-null `archived_at`.

An archived deployment that once ran on a schedule therefore shows `status: "active"`, a timestamp in `archived_at`, its old `last_run_at`, and an empty `upcoming_runs_at`.